**Our final check on a cheaper Claude configuration failed. Can I use those results to tune another round and try again?**

No: report what you have. An eval-driven cost-reduction search for a Claude app ends with the joint confirm, the closing eval check of the chosen configuration, and that check is the overall stopping rule. It has two outcomes:

- **It passes its gates**, the criteria that the configuration has to meet: ship the configuration.
- **It fails:** report the best gated configuration honestly, meaning the best one that did meet the gates.

Running a new search on the confirm data is the move to avoid. In your case, the deliverable is that best gated configuration, along with a plain statement that the joint confirm did not pass.